**Where does `tool_choice` go when streaming?**

*Anthropic Python SDK, stream helper. Same level as `messages`, or nested somewhere?*

Same level. `client.messages.stream()` takes `tools` and `tool_choice` as keyword arguments beside `model`, `max_tokens` and `messages`:

```python
client = anthropic.Anthropic()

tools = [{
    "name": "get_weather",
    "description": "Get the current weather in a given location",
    "input_schema": {
        "type": "object",
        "properties": {"location": {"type": "string"}},
        "required": ["location"],
    },
}]

with client.messages.stream(
    model="claude-opus-5",
    max_tokens=1024,
    tools=tools,
    tool_choice={"type": "any"},
    messages=[
        {"role": "user", "content": "What is the weather like in San Francisco?"}
    ],
) as stream:
    for text in stream.text_stream:
        print(text, end="", flush=True)
```

The loop reads Claude's text from `stream.text_stream` as it arrives. The tool call itself is a separate `tool_use` content block, and its arguments stream as `input_json_delta` events.